**Q: What does the Estonian company from that Code with Claude talk actually make? Just an app?**

It is more than one app. According to the description of the Code with Claude session "I built an entire music tech company with Claude", the zero-employee company from Estonia is shipping four things. The first is a macOS gesture-to-MIDI app, meaning Mac software that turns gestures into MIDI, the message format used to control electronic instruments. The second is a set of Eurorack modules, which are units for a modular synthesiser format. The remaining two are a remote synthesiser platform and a collaborative music machine. The description uses the word "shipping" for the whole list.